A sports highlights app generates its "open-source credits" screen from the packages in its TypeScript project. It calls Claude through `@anthropic-ai/vertex-sdk`. After a partial upgrade, the screen shows Apache 2.0 for `@anthropic-ai/sdk` 1.0.0 and MIT for the Vertex package.

Each TypeScript platform package switches on its own release. `@anthropic-ai/bedrock-sdk`, `@anthropic-ai/vertex-sdk`, `@anthropic-ai/foundry-sdk`, `@anthropic-ai/aws-sdk`, and `@anthropic-ai/google-cloud-sdk` go from the MIT License to the Apache License 2.0 at their own 1.0.0. An MIT entry means the Vertex package is still below that version.

Move it to v1 in the same upgrade to Claude API version `2026-10-21`. Version 1 of a platform package needs v1 of `@anthropic-ai/sdk`, and earlier versions need a release below 1, so leaving it behind installs a second, older copy of the main SDK. The license change itself requires no code edits.